Auto mode allow rules are a Claude Tag setting on the Advanced tab of a scope's page (a scope is the Slack root, a workspace or a channel). Each rule is a plain sentence that pre-approves an action Claude Tag's permission checker would otherwise flag or stop. The rules inherit downward, so one written on a workspace also reaches the channels beneath it. For that reason, keep each rule narrow.